# Design note: security gaps in the Claude Agent SDK Simple Chat App

**Context.** The Simple Chat App in anthropics/claude-agent-sdk-demos shows how to put a React frontend and an Express backend around the Claude Agent SDK. It exists to demonstrate the idea and should not be treated as a finished production system. Four considerations come with it for anyone heading toward production:

1. Isolating the Agent SDK in a separate container or service
2. Persistent storage in a database
3. Transcript syncing
4. User authentication and authorization

The second and third deal with what survives a server restart. This note covers the first and fourth, which deal with security.

**What the agent can reach.** The agent has access to tools like Bash, file system operations and web requests. For that reason, a production design should move the Agent SDK out into its own container or service, an arrangement that provides better security isolation.

**Who can reach the chats.** The demo includes neither authentication, which establishes who a user is, nor authorization, which decides what that user may access. As a result, anyone can access any chat. A production version should add both.

**How the two relate.** These changes answer different questions, and neither replaces the other. Separating the SDK concerns an agent equipped with shell, file and web tools. Adding authentication and authorization concerns the people using the app and which chats are open to them.